Masking the full values of `AWS_ACCESS_KEY_ID`, `AWS_SECRET_ACCESS_KEY` and `AWS_SESSION_TOKEN` for Claude Code's sandbox requires no extra pairing step, since Claude Code treats that trio as one AWS credential on its own. Variables with custom names, such as `MY_KEY_ID`, must be linked explicitly. Be aware that an explicit pair mentioning even one of the conventional names takes the place of the automatic link. Explicit pairs are written in `sandbox.credentials.awsPairs`, which starts out unset.